**Decision guide: does Claude's text editor tool fit your project?**

The text editor tool is an Anthropic-defined tool through which Claude works directly with a code base, viewing and changing files instead of only suggesting edits. Four questions help decide whether it suits a project.

*Is the task about files?* The tool can be built into development tools or an IDE. Suitable projects include a system in which Claude reviews and improves code, an assistant that helps diagnose and fix bugs, conversion of files from one format to another, and workflows that document code automatically.

*Does your model support it?* All models do, by way of the Messages API at `/v1/messages`.

*Is it on your platform?* Seven platforms offer the tool through the Messages API:

- Claude API
- Amazon Bedrock
- Amazon Bedrock (bedrock-runtime)
- Claude Platform on AWS
- Claude Models on Google Cloud (Anthropic managed)
- Claude Models on Google Cloud (Google managed)
- Microsoft Foundry

*What is its data handling status?* Requests to `/v1/messages` with the text editor tool are eligible for zero data retention, although restrictions apply to Covered Models. The tool is eligible for HIPAA readiness as well.

One design consequence remains after these questions. The text editor is a client-side tool, meaning that it runs in your own environment. Choosing it commits you to writing the code that carries out Claude's file commands and returns results, including errors such as a missing file or a denied permission.